Sensitivity label blocking, the Enterprise plan feature that keeps Claude away from chosen Microsoft Purview labels, does not reach an open add-in immediately. If Claude for Excel, PowerPoint, Word, or Outlook was already open before the organization blocked its first label, that add-in checks no labels until it is reopened. For later changes to the list of blocked labels, wait 15 minutes, then reload the add-in, and reopen the document if it is open.